A Model Context Protocol server does not have to keep an asynchronous task around indefinitely. After the task's time to live has run out, the server is permitted (MAY) to set its status to `failed` whenever it chooses and afterwards to delete it, again with no fixed schedule. The time to live that unlocks this cleanup is the task's `ttlMs` value. The permission comes from the MCP Tasks Extension proposal, SEP-2663, dated 2026-04-27, a historical record that does not reflect protocol changes made after finalization.